Suspecting a bad key, the developer of a greenhouse watering scheduler replaces it, yet the same request still fails whenever the agent's own script sends it. The agent runs on Claude Managed Agents, which is in beta under the header `managed-agents-2026-04-01`, and the script executes in a cloud sandbox with `limited` networking.

A valid key is not enough there, because the Claude API restricts certain calls that come from `limited` sandboxes. Restricted calls return 400 or 403, with a message such as `Access restricted by network policy. Contact IT Administrator.`, and they must be moved out of the sandbox. File uploads and downloads can return 404 with no stated cause. For those, the developer checks which organization owns the key and moves the call out if another organization does.